A team that already knows the Claude API's model list for Enterprise Frontier Safeguards (EFS) has no second list to learn for one Google Cloud offering. EFS, in beta for customer traffic on the Messages API, lets the company or its customer hold the safety data bucket. The shared list is Claude Haiku 4.5 and 5.5, Claude Sonnet 4.6, 5, 5.5 and 5.6, Claude Opus 4.5, 4.6, 4.7, 4.8, 5, 5.5 and 5.6, and Claude Fable 5, 5.1 and 5.2. The offering that mirrors it is Claude Models on Google Cloud (Anthropic managed).